Seven steps make up one pass when a Go application handles Claude's tool calls itself instead of using the beta tool runner:

1. Send the request with `client.Messages.New`.
2. Add `resp.ToParam()` to `messages`.
3. Print any text blocks in the response.
4. `continue` if the stop reason is `pause_turn`.
5. `break` if the stop reason is anything but `tool_use`.
6. Run the tool calls.
7. Append their results to `messages` as a user message.

This ordering is the manual tool loop of the Claude Go SDK. It is not the pattern for async tools, which have a manual loop of their own.